A Workspace's `external_key_id`, set through the Claude API's Update Workspace endpoint, points to a customer-managed encryption key (CMEK) configuration and is write-once. Sending a new ID is therefore not a way to rotate keys, since an attached key cannot be detached or replaced. Rotation of key material happens on the underlying key in the organization's cloud KMS, and the `external_key_id` stays the same.